Fewer changes from the baseline is the last thing consulted when two Claude API configurations, each a combination of model, effort and thinking, cannot be told apart on speed. Ahead of it stand higher quality, checked first, and lower cost, checked second. "Cannot be told apart" has a fixed meaning here: the test for a difference in seconds named in rule 4 fails to separate them. This ordering is rule 5, the tie rule, of a measured latency search.